Wedding guests reply to invitations in rambling emails, and an event planning tool needs each reply as fixed fields: attending, headcount, meal choice. The developer currently asks for generic JSON with `json_object` and patches missing keys afterward.

Through Anthropic's OpenAI SDK compatibility layer, that request returns a 400 error, as do `text` and any other unsupported value. The one accepted form of `response_format` is type `json_schema` with `strict: true`, which suits this job: the three fields are declared in the schema. The JSON Schema limitations of Claude's structured outputs feature apply to it.

Placement of explanatory text matters. A note such as "headcount includes children" does nothing in `response_format.json_schema.description`, which the layer ignores. It belongs in a `description` inside `schema`. If a response ends with `finish_reason: "length"`, the JSON can be cut short or absent and should be discarded.